**When is `server_error` the right thing to tell Claude?**

*I assumed any failure in our call to `auth.claude.com` should immediately become `server_error` for the connector flow. A teammate says that's too eager.*

Your teammate is right. In sign-up from a connector (signing in with Claude, currently a beta service), a sign-in request that fails for a reason other than `access_denied` gets a retry first. Keep the authorization request that Claude sent you, and offer the person a chance to try again.

If the failure persists, redirect to Claude's `redirect_uri` with Claude's `state` and `error=server_error`. An `access_denied` result is handled differently: show your login page with a way to cancel.